**A house-hunting chat whose history holds the old server label**

Buyers keep one conversation open for months with a home search assistant written in Go. Its listings server, attached through the MCP connector, has a name that Claude Sonnet 5.6 rejects with a 400 error.

The new name goes in three places: `mcp_servers` (Go: `MCPServers`), `tools` (Go: `Tools`) and, for a running conversation, the `server_name` (Go: `ServerName`) of each `mcp_tool_use` block that is sent back. The last change edits earlier turns, which returns errors by default. Until the conversation ends, send the `thinking-binding-controls-2026-08-01` beta header with this setting:

```json
"thinking": {
  "type": "adaptive",
  "block_binding": { "prefix_mismatch_behavior": "drop_block" }
}
```

Failing thinking blocks are dropped and listed in `input_transformations`. Dropping blocks can raise output tokens, so the setting is only a stopgap.